**"Couldn't load the history of cloud session" in Claude Code**

*Question:* Teleporting a cloud session into my terminal gives me this. What should I check?

```text
Couldn't load the history of cloud session session_01HJKLMNOPQRSTUVWXYZ. Check it at https://claude.ai/code/session_01HJKLMNOPQRSTUVWXYZ?from=cli
```

*Answer:* Open the link in the message and look at the session in your browser. Claude Code did find the cloud session you asked it to pull into the terminal, but its request for the conversation history came back as not found. The link has the form `https://claude.ai/code/<session-id>?from=cli`. If the session opens in the browser and the same teleport fails with this message again, report the problem.